**Q: I'm new to this plugin. How far back does the alts brief look when it lists recent capital calls and distributions?**

The `/alts-brief` skill in Anthropic's Claude for Financial Advisors plugin reports recent capital calls and distributions over what it calls a lookback window. By default that window runs from the last brief, or covers the trailing 12 months if this is the first brief. Sometimes it is unclear which case applies. The skill then has Claude use the trailing 12 months, say so at the point where the activity is reported, and put the question to the advisor in the brief's close. The brief is not held back while waiting for that answer.